**What does my script have to print so Claude Desktop connects to the new machine?**

*It currently logs "Creating VM…", a few progress lines, and the hostname last. Good enough?*

Not yet, if those progress lines go to standard output. A command in an `sshHostCommands` entry, which Claude Desktop runs to create a remote machine, has to write the host to standard output, write nothing else there, and finish with exit code 0. Two formats are accepted. The first is a single line holding `host` or `user@host`, in the same form as the `ssh_host` parameter of an SSH link (a `claude://code/new` link):

```text
dev@devbox-1234.example.com
```

The second is one JSON object with an `sshHost` field.